**Q: Isn't the official MCP approach to wrap lists in something like `{ "items": [...] }`? That's what I've always done.**

A: Wrapping was necessary when a tool result's `structuredContent` had to be an object, but Model Context Protocol (MCP) proposal SEP-2106 (created 2026-01-06, Final) considered requiring it and rejected the idea. It gave four reasons:

1. Wrappers add unnecessary complexity to responses.
2. They conflict with common API design patterns.
3. They prevent direct schema validation of the actual response structure.
4. JSON Schema already handles array validation.

Existing object-only schemas remain valid, so your wrapped tools keep working. If you switch to bare arrays, the server MUST also emit a `TextContent` block containing the serialized JSON, because pre-SEP clients may reject non-object `structuredContent`.